`/v1/deployment_runs` is the raw HTTP path for deployment runs, the records of trigger attempts in Claude Managed Agents. `GET /v1/deployment_runs?deployment_id=...&has_error=true` lists the failed runs of one deployment, and `GET /v1/deployment_runs/{deployment_run_id}` fetches a single run by its ID. The feature is in beta, so raw requests send the `managed-agents-2026-04-01` header themselves:

```bash
curl -fsSL "https://api.anthropic.com/v1/deployment_runs?deployment_id=depl_01xyz&has_error=true" \
  -H "x-api-key: $ANTHROPIC_API_KEY" \
  -H "anthropic-version: 2026-10-21" \
  -H "anthropic-beta: managed-agents-2026-04-01"
```